**Settling rules disputes at the game table**

A board game publisher builds a phone helper on Claude so that players can ask how a card or tile works. The publisher wants it treated as a restricted tool and asks what the design needs.

On Claude Platform this is a domain assistant, and offerings are classed as promptable or non-promptable by what end customers can do. A domain or company-data assistant is non-promptable only when all three of these hold:

- It answers solely from sources the developer controls, here the publisher's rulebooks.
- It checks each reply against those sources.
- It declines everything else.

Two out of three is not enough. If players can ask in their own words and receive Claude's answers as written, the helper is promptable, even though it covers nothing but board games.